Ingrid has 3,000 colleagues on Claude Enterprise and has been asked what will happen to costs once chat and Claude Cowork merge into unified Claude. She has only guesses, and her first idea is to switch it on for the IT team and multiply.

A pilot is a sound approach, and an optional one. An admin can give unified Claude to a small set of members first, analyze their usage and extrapolate to the wider organization. A suggested rhythm is two weeks of monitoring usage and collecting feedback, followed by expansion in waves.

An IT-only group would teach Ingrid less, though. The pilot group should look like the organization: several functions, and people who have used Cowork mixed with people who haven't. Before starting, she should decide what she wants to learn and put the matching data sources in place.